Odile runs a small game studio's tooling and has traced Claude Code's "skill or command name refused" notice to three items: her own skill folder with a stray invisible character, a skill whose frontmatter name is several hundred characters long, and a skill from a plugin that someone else wrote.

For her own items, the fix in Claude Code is to remove the characters that a name can't hold (hidden, direction-changing or blank-like characters, `<` and `>`). She does that by renaming the folder or file, or by editing the `name:` line. The long name has to be shortened, because names over 256 characters are refused. She then restarts the session, a step that isn't needed when the file is in a directory that Claude Code watches for changes. For the plugin's skill, she asks the plugin's author to rename it.